**First time running Terraform, a bit nervous. I'm applying the Enterprise Frontier Safeguards S3 storage file. What should I look at before confirming, and what does success look like?**

Run the commands from the Claude Console's **Connect storage** dialog, which come with your values filled in, and leave the file unedited. Terraform shows a plan and waits for you to type `yes`. Read that plan first, on this apply and on every later one. If the very first plan lists anything to destroy, stop there.

When the customer-owned storage setup for Enterprise Frontier Safeguards (beta) applies cleanly, the run ends with `Apply complete!` and prints its outputs. Among them are the bucket's name, the bucket's region, and the ARN of its KMS key.